**Troubleshooting long-running tools in the Claude Agent SDK for TypeScript**

**A background shell command stopped on its own.** Before version 0.3.285, the `timeout` of the Bash and PowerShell tools was ignored for a `run_in_background` command. That release made it a real bound, with a default of 30 minutes and a maximum of 2 hours. Read the `stopped` task notification: when the stop came from this limit, it says why.

**An urgent user message did not stop the turn.** Version 0.3.286 changed what a person's message with priority `now` does. Running shell commands, agents and MCP calls move to the background, and the message joins the turn in progress instead of stopping it.

**A web call came back with no content.** From version 0.3.287, a WebFetch or WebSearch call that steps aside for a priority `now` message reports this `tool_use_result`:

```ts
{ detachedToolCall: true }
```

The actual result follows in a later turn, so the host should treat the call as pending.

**A fetched page is too long to read in one call.** Version 0.3.290 gave the WebFetch tool input an optional `offset` field for reading on through long pages.

**Paging through a subagent's messages returns more rows than before.** As of version 0.3.285, `getSubagentMessages()` also returns the messages that a subagent read while it ran, for example one that was sent to it. Its `offset` and `limit` count those rows. This `offset` belongs to `getSubagentMessages()` and is separate from the WebFetch field of the same name.